Sophisticated use cases that do not involve coding are one thing companies build with Claude Opus 4.6 inside their products. Anthropic names Shortcut and Hex as two companies doing this and lists the topic under the heading "Beyond code generation." It is one of the learning points of the webinar "Building Products on Claude Opus 4.6 — A Customer Success Story with Shortcut and Hex."